An architectural audit finds a codebase's structural weaknesses, targeted refactoring deals with the worst ones, and meaningfully broader test coverage keeps the next round of features from bringing them back. Anthropic prescribes this set of steps for Launch stage technical debt in "The Founder's Playbook: Building an AI-Native Startup." According to that guide, shortcuts taken for speed were a reasonable trade while building the minimum viable product (MVP), but the cost of fixing them rises with every delay once the product launches.